**Quick comparison, please: attaching Agent Skills in the Messages API versus Managed Agents.**

Usage differs by product, so the configuration goes in different places.

- **Messages API:** list each Skill's `type` and `skill_id` in `container.skills`. The request also includes the code execution tool, whose container the Skills run in.
- **Managed Agents:** there are two options. You can attach skills in the agent's `skills` array, or load them from a GitHub repository mounted on the session.

When moving between the two products, the field name is the detail to watch: `container.skills` belongs to the Messages API, and the `skills` array sits on the agent in Managed Agents.